Picking a version of Claude's web search tool starts with the capability you need. If an agentic workflow calls for response inclusion control, the version to request is `web_search_20260318`. Dynamic filtering, where code written by Claude trims the results so that only relevant material reaches the context window, first appears in `web_search_20260209` and continues in later versions. Plain searching with neither addition is what `web_search_20250305` provides. These three type strings are the available versions.